Using a search limited to platform.claude.com, a developer of a school-bus routing system hunts for two things that a coworker mentioned: complete Claude applications that can be deployed, and step-by-step lessons. He expects to find both hosted on that site and wonders whether he misheard.

He heard correctly, but these two Claude learning resources are hosted elsewhere. The deployable applications built with the Claude API are the Quickstarts, and they are on GitHub in the anthropics/claude-quickstarts repository. The lessons on building with Claude are the Courses, and they are on academy.claude.com.

```
https://github.com/anthropics/claude-quickstarts
https://academy.claude.com/courses
```

He should go to those addresses directly. The remaining three learning resources, namely the Claude Cookbook, the use case guides and the Glossary, do have addresses on platform.claude.com, so his original assumption holds for them.